A developer who finds the string `claude-fable-5` in a Claude API request is looking at an older Fable model that still works but has been succeeded. That ID belongs to Claude Fable 5, which Anthropic released on June 9, 2026 and now labels legacy. The role of current Fable model has passed to Claude Fable 5.2. Anthropic's suggestion for applications still on the earlier model is to think about moving them to Claude Fable 5.2.